**Can I tack partial output onto an async call's first running result? Claude's reply to it was empty, so I dropped the reply, and the job isn't done.**

Leave that block unchanged. On the Claude API, output doesn't belong in a first running result, which is the call's initial result saying that the work is under way. Since you left Claude's response out of `messages`, the last `user` message still holds that block, and a message can carry only one result per call.

You have two ways to deliver the new output. The default is to keep waiting and include it in the call's final result. If Claude should see it sooner, send the request again, and once Claude's response is in `messages`, send the output as a late result after it.